On a Windows workstation, Arjun is chasing a puzzle: he wants to compare what Claude Code gets from look-only shell commands with what he sees when he types them in Git Bash. The comparison is cleaner if Git Bash runs them in both cases.

Claude Code has a switch for where these commands execute. With `CLAUDE_CODE_DISABLE_IN_PROCESS_SHELL_READS` set to `1`, read-only Bash commands on Windows run in Git Bash rather than inside Claude Code. The variable requires Claude Code v2.1.333 or later. From PowerShell, Arjun sets it before launching:

```powershell
$env:CLAUDE_CODE_DISABLE_IN_PROCESS_SHELL_READS = "1"
claude
```

The assignment prints nothing on success, so he confirms it in the same shell with `echo $env:CLAUDE_CODE_DISABLE_IN_PROCESS_SHELL_READS`. The value lasts for that terminal session.